`TryPickContentBlockStart`, `TryPickContentBlockDelta` and `TryPickContentBlockStop` form the content block group of TryPick methods on `RawMessageStreamEvent`, the event type of a stream in the Claude API C# SDK. Each one picks the matching content block event: start, delta (an incremental update) or stop. The delta method is the first step in reading streamed text, where `streamEvent` is the current event:

```csharp
if (streamEvent.TryPickContentBlockDelta(out var delta) &&
    delta.Delta.TryPickText(out var text))
{
    Console.Write(text.Text);
}
```